The `k12-check-for-understanding` skill, published by Anthropic in anthropics/k12-teacher-skills, has Claude ask for the grade when it is not stated or inferable. The question comes before Step 2, where the check is grounded in the standard. The skill's reason is that a topic such as "fractions" spans several grades, and the standard decides the number values, the representations and what is on-grade.